"Your organization only allows inviting people with an email address at your company. Check the address, or ask your admin." Claude shows this refusal on Enterprise plans when artifact invitations are limited to sibling organizations under the same parent and the address isn't at a company-verified domain. A valid work address, typed in full because no suggestions appear, gets an Invite option labeled "Within your parent organization." This happens when "Email invitations outside your organization" is off and an Owner has enabled the beta setting "Email invitations within your parent organization."